After an hour of work with Claude Code in VS Code, a mobile developer named Ibrahim wants to look over everything that Claude edited before he commits, without opening each file separately.

Claude Code 2.1.334 gave the VS Code extension two routes to that view. The chat header shows a count of changed lines, and there is a "Review Session Changes" command. Both open the files that Claude edited in a session in one diff tab, a view of the changes.

For an edit that is still waiting on his approval, the same release added an "Open diff" link to edit and write permission cards. That link appears in chats opened from the session list. It is absent in the extension's new look, so Ibrahim won't find it there.